A freelance web developer named Tunde heard that Claude can take a pile of related tasks and run them side by side, but he can't find where to begin.

He is looking for Claude Code Projects, where one ongoing conversation with Claude starts a thread (a separate working session) for each task. Projects are in public beta on Pro, Max, Ultra, Team, and Enterprise plans.

There are two main places to look for the **Projects** item: the sidebar at claude.ai/code, and the Code tab of the desktop app. If it's missing from both, Tunde should check the **More** menu and the tabs in **Your library**. One exception applies to Enterprise Standard and Chat seats: they don't include Claude Code, so those users select **Projects** in the sidebar at claude.ai.